When an aggregate behavior rate in Microsoft Clarity moves, the change can come from rates inside each cohort or from a shift in the mix of devices, sources or page templates. Explaining the movement by pulling those two apart, with a numerator and denominator that are compatible, is the purpose that the Clarity Insights Skills - Automations.app plugin lists for its clarity-cohort-mix-decomposition skill.